**Why a mistyped Claude Code command is reported, not guessed**

Typing a misspelled command in Claude Code and pressing Enter once ran whichever command was the nearest fuzzy match. The same happened for a command that the session did not have available. Both cases now produce a report to the user, while a prefix or an alias continues to run its command. This stricter slash-command handling shipped in Claude Code 2.1.236 on August 19, 2026.